# Troubleshooting plugin submissions to Anthropic's directory

These entries apply to the developer portal at claude.ai/directory/manage, where plugins for Claude are submitted from GitHub.

**The portal stops at the GitHub access check.**
The portal verifies that the GitHub account connected on claude.ai can push to the repository. Connect that account before submitting. If it is connected but can't push, ask a repository admin for write access. Submitting also requires a plan and role that can submit and a repository on github.com that holds the plugin.

**Validate reports a finding that blocks submission.**
**Validate** runs the directory's validation checks on the plugin. The fix belongs in the repository: change the files, push, and select **Validate** again.

**Validation passed, and then a teammate pushed to the branch.**
A validation result covers one commit only. After any push to the branch, validate again before moving on in the submission.

**The branch to follow is named something like `feature/listing`.**
Pasting a folder link is the wrong approach for a branch name that contains a slash. Type the name in **Branch or tag**, or put it in **Repository** in the form `owner/repo@branch`, for example `acme/helper@feature/listing`.

**Push updates were skipped at submission time.**
With the **GitHub push webhook** option, the first chance to configure the webhook is **Set up push updates** on the **Plugin submitted for review** page. To do it afterward, open the plugin from **Submissions** and select **Set up** under **Updates** on the **Settings** tab.

**The webhook can't be set up by the person who submitted.**
Webhook setup needs admin access to the repository on GitHub. Push access alone isn't enough.